A developer's release assistant often gets two tool calls in one Claude response: `run_tests`, which takes 4 minutes, and a quick changelog lookup. Her loop holds both results until the tests finish.

Async tools on the Claude API fit this case. When Claude calls several tools in one response (parallel tool use), some of those calls can be async: answered at once, with the outcome sent later. On a model that supports async tools, she declares the wait tool, which lets Claude wait for results, from the conversation's first request:

```json
{ "type": "wait_20261101", "name": "wait" }
```

She then answers both calls in one user message, marking only the slow one `running`:

```json
[
  {
    "type": "tool_result",
    "tool_use_id": "toolu_01",
    "content": "Started job 12. The tests are still running.",
    "status": "running"
  },
  {
    "type": "tool_result",
    "tool_use_id": "toolu_02",
    "content": "The changelog lists 3 entries."
  }
]
```

The lookup's result has no `status`, so it is final. The test outcome follows as a second result for `toolu_01`. Only calls to custom tools that the request defines can be async.